### Tune the prompt on a cheap model, then move it?

*To save eval budget I want to iterate on my prompt with a small Claude model and carry the winner over to whichever model we finally pick. Smart?*

It would likely waste the iteration, because prompt wins do not transfer across models. Measured gains of +30 points on one model family and +15 on another were each specific to that family. In another case, one newer model's failure mode could not be addressed through prompting at all. For these reasons an eval-driven cost-reduction search settles the model first, through the model × effort comparison, and freezes it. Prompt hillclimbing, the loop of editing and re-scoring, starts only after that and runs on the model you will ship.